**`/install-github-app`**

The `/install-github-app` command received two updates in Claude Code 2.1.327. First, it now asks for confirmation before it changes a repository. Second, its repository, secret and API key steps use the standard list and keys, and they come with shorter messages, a spinner and clearer errors.

```
/install-github-app
```